Which Claude organization did the customer pick on the approval page? The Linked billing (beta) code exchange response won't tell you. What it does give you is a handle for the new connection, which your back end will need if it ever has to end the link. Save that handle next to the rest of the customer's record. Its field name in the response is `connection_id`.